**Sanity check on this YAML: can an agent touch `main`?** It's from the settings file of our self-hosted Claude Managed Agents server.

```yaml
git:
  allowed_hostnames:
    - github.com
  allowed_push_refs:
    - refs/heads/agent/
```

An agent can't push to `main` with this configuration. `allowed_hostnames` permits cloning from and pushing to GitHub, and `allowed_push_refs` decides which branches accept pushes. Because `refs/heads/agent/` ends in `/`, it matches every branch beneath that prefix, so `agent/fix-tests` is allowed while `main` is not. Be aware of what "allowed" includes: agents can force push to any of those `agent/` branches, and a force push can erase a branch's history. Only GitHub, as the Git host, can block that, so protect any branch you care about there.